**Q: I put `CLAUDE_CODE_ENABLE_CFC` with the value `1` in my project's settings file so Chrome integration starts automatically in Claude Code. Nothing happened. What controls this?**

Claude Code ignores the value `1` for this variable in project and local settings, which is why your change had no effect. Export it in your shell instead:

```bash
export CLAUDE_CODE_ENABLE_CFC=1
claude
```

With `1`, a CLI session starts with Chrome integration on; with `0`, it starts with the integration off. Three controls are involved, in this order of priority: the `--chrome` and `--no-chrome` flags win over everything, `CLAUDE_CODE_ENABLE_CFC` comes next, and the `claudeInChromeDefaultEnabled` setting comes last.